# Code review: keys and a silent throw in a Claude Code mod

This review covers a Claude Code mod whose `ui.render` hook returns a tree of elements for a settings pane. It found four problems, each with its own message.

**1. A numeric key on an `Input`.** The element's props include this fragment:

```js
key: 3
```

Claude Code reports `<Input> needs a key`, because a `key` has to be a non-empty string. An empty `key`, or none at all, produces the same message, and a `Select` with the same fault gets `<Select> needs a key`. Replace the value with a string:

```js
key: "size"
```

A `<Button> needs a key` message has the same fix.

**2. A copied key.** A second `Input` was pasted from the first and also carries `"size"`. The result is `Input "size" is drawn twice; each takes its own key`. The message names the kind of element, and two elements of that kind can't share a `key`. Rename one of them.

**3. Two buttons with one label.** Both buttons are labeled "Reset" and neither has a `key` prop, so both use the label as their key. In the mod's test, `press` fails with `key each once`, because more than one button matches the key passed to it. Give each button a `key` of its own.

**4. A throw with no text.** The mod's `Client`, in `client/spinner.js`, contains:

```js
throw new Error()
```

When it fires, the line shown in the `Client`'s place reads `my-mod: Client client/spinner.js: the module failed without a message`. Pass a message to the error and the line shows that message:

```js
throw new Error("spinner has no frames")
```

Reviewers on a release before v2.1.289 saw `Error` as the reason for the same bare throw.